`granted_at`, a field of the `plugin_share` object in the Claude Enterprise Plugins API, starts out as the time the owner of a member-owned plugin gave the share, for example `2026-08-20T15:12:00Z`. It does not always stay that way. If the owner later changes the share in claude.ai, the field holds the time of that change. `GET /v1/organizations/plugins/{plugin_id}/shares` sorts its results by `granted_at` in descending order, so the most recently given or changed share comes first.